Section 10.1.3, Confidentiality and Privacy, belongs to the FDA clinical protocol template in the clinical-trial-protocol skill of Anthropic's anthropics/healthcare repository. It describes protections for keeping participant data confidential, including but not limited to forms, records and samples, along with participant privacy. Authors are told to include procedures for maintaining participant confidentiality, privacy protections, any special data security requirements, and record retention per the sponsor's requirements.